**Having Claude fetch a one-time code from email**

A site's one-time code can be found by Claude in a connected app such as email and then offered on the secure sign-in form, where the user would otherwise type it. The cost is that the code enters the conversation: the inference provider receives it, and the conversation's history on the device keeps it. Admins of Claude Desktop on third-party (3P) who don't use the Enterprise Admin Console first bring devices to version 20.10192.0 or later, because older versions don't know the setting. They then set `builtinBrowserSignInCodesEnabled` to `true` next to the browser key:

```json
{ "builtinBrowserEnabled": true, "builtinBrowserSignInCodesEnabled": true }
```